**Entries in the `mcp_servers` list**

`mcp_servers` is a list argument of the `Agent` class in the anthropics/claude-quickstarts `agents` project, and each of its entries is a dictionary describing one MCP server. The README's example configures a stdio server using three keys: `type` set to `"stdio"`, `command` set to `"python"`, and `args` set to `["-m", "mcp_server"]`.

```python
mcp_servers=[
    {
        "type": "stdio",
        "command": "python",
        "args": ["-m", "mcp_server"],
    },
]
```